**I'm writing a test that asserts every response in my agent loop contains a `thinking` block. It's flaky. Is my setup broken?**

The assertion is too strict. Within a Claude API tool loop, Claude determines again on each request whether it needs to think, so the `thinking` block can be missing before the tool call or after the result. Typically, most of the reasoning happens on the first request after user input. A later request that only processes tool results can skip thinking at any effort level, including `xhigh` and `max`.

Treat the block as optional in your test and in your parsing code. Its presence is still useful as a signal, because looking for `thinking` blocks in a response is how you confirm whether Claude thought.